To learn which model will answer a request sent to Claude from Siri, Spotlight or an iOS shortcut, open the Claude app and look at the default model shown there. That default is the one used. The rule applies to the "Ask Claude" intent of Claude for iOS, a feature of iOS 18 and later, both in standalone use and as a step in the Shortcuts app.